Still a member, still able to sign in again: that was a person's status after one kind of request that Claude Enterprise (claude.ai) organizations could make from November 5, 2026. The request was in beta, used a beta header, and left some things not ended. Because membership was unchanged, it was not a way to remove someone. The capability was signing a member out of Claude everywhere with the Admin API.